**Per-message effort: retry rules by model and token**

Per-message effort isn't available on Claude Opus 4.8 or Claude Sonnet 5, so your own retry of a refused request handles the effort message like this:

| Retry | Action |
| --- | --- |
| No fallback credit token, either model | Leave the message out |
| Token, Claude Opus 4.8 | Leave the message in |
| Token, Claude Sonnet 5 | Leave out the message and the token |
| Token, and the retry returns a 400 error for the message | Leave out the message and the token |